**Claude Desktop cards about the `sshTransport` setting**

Two error cards name `sshTransport`. Both appear when the built-in SSH client made a connection to a host that needs the device's OpenSSH client. "Ask your admin to change sshTransport from builtin to system-openssh" means the configuration sets `sshTransport` to `builtin`. "Ask your admin to correct the sshTransport setting" means Claude Desktop can't read the value, for example because it is misspelled. Each title gives the step to follow.